A data engineer at a publishing house needs all several hundred attachments of a large Claude project. She noticed a string in the first response and plans to decode it so that she can compute where later batches begin.

That string is the pagination token of the Claude Compliance API's List project attachments endpoint, and it is meant to be handed back untouched. It is opaque: clients should not parse or interpret it, because its format may change without notice. She reads `has_more` to learn whether more records exist, then sends the current response's `next_page` value as the `page` query parameter of the next request:

```bash
curl "https://api.anthropic.com/v1/compliance/apps/projects/$PROJECT_ID/attachments?page=$NEXT_PAGE" \
    -H 'anthropic-version: 2026-10-21' \
    -H "Authorization: Bearer $ANTHROPIC_COMPLIANCE_API_KEY"
```

She repeats this while `has_more` is true.